Quoting make-to-order jobs, writing up nonconformances and 8Ds, working out why a machine broke down and reporting the morning numbers are among the plant tasks covered by twelve skills in one Anthropic plugin. That plugin is Claude for Manufacturing, found in the GitHub repository `anthropics/claude-plugins-official`. Anyone adopting it should note its terms. It ships AS IS with no warranty, as a reference implementation that nobody actively maintains or monitors, and contributions are not accepted.